A 1M-token context window is not limited to the newest Sonnet releases on Claude Platform. A team maintaining an application on a 4-series Sonnet can have that window, together with as many as 128K output tokens, and adaptive thinking is the mode recommended for its requests. The previous-generation model that matches this description is Claude Sonnet 4.6.